Letting Claude Tag answer in a Slack channel with guests means choosing how much setup comes along, and guests can read its posts whichever value is picked. To limit Claude to channel-only access while a guest is there, keeping the channel's own instructions, pick **Channel only**. To keep repositories, memory and skills, plus the bundles, connectors and instructions from the workspace and the **Slack** page, pick **Full access**. Both are values of **How should Claude work in channels with guests**.